Code that already parses failed Claude API responses needs no second parser for managing people in a Claude Enterprise (claude.ai) organization. A rejected role change, a refused member removal or an invite created when no purchased seat is free all produce an error body laid out the usual way, because the Admin API's user-management endpoints under `https://api.anthropic.com/v1/organizations/` follow the standard Claude API error response shape.